**Planning sheet: fitting a monthly report job into Message Batch limits**

A publisher wants Claude to write an abstract for each of 60,000 articles once a month. Nobody waits on screen for the output, so the team plans to use the Message Batches API (`POST /v1/messages/batches`). This endpoint accepts many Messages API requests together and processes them asynchronously. The plan has four lines.

*Cost.* All token usage in a batch is charged at 50% of standard prices. In exchange, the job runs in three stages: submit the batch, poll until it finishes, then fetch the results.

*Number of batches.* A batch has two ceilings, 100,000 requests and 256 MB. The 60,000 articles are under the count limit. At roughly 10 KB per request, however, they add up to about 600 MB, so the size limit decides the matter and the team needs at least three batches.

*Delivery time.* Most batches complete within 1 hour, but the maximum is 24 hours. The planner therefore submits a full day before the abstracts are due.

*Collection deadline.* Results stay available for 29 days, counted from the creation of the batch and not from its completion. A batch that takes the full 24 hours leaves about 28 days for the download.

The scheduler, written with the Anthropic Python SDK, does not assume a finish time. It asks for the batch again once a minute and moves on only when `processing_status` equals `"ended"`:

```python
import time

while True:
    batch = client.messages.batches.retrieve(message_batch.id)
    if batch.processing_status == "ended":
        break
    time.sleep(60)
```

Here `client` is an `anthropic.Anthropic()` instance and `message_batch` is the object returned when the batch was created.